**My provisioning job retries failed calls. Is it dangerous to repeat a workspace rate limit update?**

Repeating it is safe. In a request to the Claude Admin API's Set Workspace Rate Limits endpoint, each entry in `limits` either sets an absolute number or clears the override with `null`. Sending `{"type": "requests_per_minute", "value": 2000}` twice leaves the override at 2,000.

The catch involves other editors. A resend overwrites whatever someone else changed in the meantime on the limiter types it names. Suppose a colleague moves `requests_per_minute` to 1,500 between your first attempt and your retry: the retry puts it back to 2,000. Types absent from your request keep their current values, so name only those you intend to change. Setting workspace limits isn't available on Claude Platform on AWS.